**Why a deleted MCP Tunnels route can survive an upgrade**

You remove a route, run `helm upgrade`, see no error, and the route is still there. In a Kubernetes deployment of MCP Tunnels, Anthropic's private beta feature for reaching private MCP servers from Claude, this silent failure comes from the way Helm deep-merges map fields when `--reuse-values` is on the command. The recommended practice is to maintain a values file holding the full configuration rather than depending on `--reuse-values`.